After correcting a bad setting, a Claude Tag API caller whose Slack channel was set up with nothing stored has two ways forward: repeat the setup request, or change the channel's settings. This applies when the message followed the pattern `settings.{setting}: {reason}`, whose code is `slack_channel_set_up_settings_refused`. It also applies when the message was `settings.environment_id: names no environment the organization can use`, whose code is `slack_channel_set_up_environment_not_found`. The API is a beta that only Claude Enterprise organizations can use.